**Can a Claude Code prompt hook see the screenshots I send?**

*Question:* I wrote a `UserPromptSubmit` hook for Claude Code. When someone sends an image along with their message, does the hook get any information about it, or only the text?

*Answer:* It gets information about the image as well. Claude Code 2.1.348, released December 15, 2026, added `attachments` to the input of `UserPromptSubmit` hooks. The field holds the images and documents that were sent with the prompt, and each image comes with a file path. The release notes promised a file path for images specifically, so don't assume that documents carry one too. If your hook never sees `attachments`, check which version is installed:

```
claude --version
```